**Usage, Cost and Rate Limits tabs: release date**

The Usage, Cost and Rate Limits tabs had a release date of June 27, 2024. Together they covered API usage, billing details and rate limits for Anthropic's API. The date and tab names come from a reference answer in the evaluation set of the July 2024 Claude Cookbook guide "Retrieval augmented generation", which used the Claude Documentation as its knowledge base.